**Q: I'm new to embeddings. Once my Claude tools are just lists of numbers, how can the code tell which one is relevant to a request?**

It looks at how near the vectors are to each other. In the Claude Cookbook recipe "Tool search with embeddings", two pieces of text with similar meanings have embedding vectors that lie close together in vector space. The measure of that closeness is cosine similarity.

The recipe's Python code embeds with all-MiniLM-L6-v2, which returns normalized vectors, so a dot product gives the cosine similarity:

```python
similarities = np.dot(tool_embeddings, query_embedding)
```

`tool_embeddings` holds one vector per tool and `query_embedding` is the vector for the request. For the test query "I need to check the weather", the highest scores were `get_weather` (0.560), `get_forecast` (0.508) and `get_air_quality` (0.401).